An admin at a boat-marina booking service opens the Claude Console to link a Google bucket for safety data and finds she can't pick Google's option. She considers working through her Google Cloud policies anyway and sorting it out later.

She should stop there. On Claude Platform, customer-owned storage in Enterprise Frontier Safeguards (beta) holds a workspace's Sealed Safety Data in your own bucket, and two Console checks come first. The Programs page shows Enterprise Frontier Safeguards with a **Configure** button when the organization has access. And on the Data retention page, with **Organization** selected at the top, **Google Cloud Storage** must be selectable under **Connect storage**.

She should confirm that **Organization** is selected. If **Google Cloud Storage** still can't be chosen, her next step is contacting her Anthropic account team, before starting part 1, the organization policy check.